`"action": "attested"` paired with `"status": "accepted_risk"` in a Security posture activity from the Compliance API Activity Feed describes a new attestation, which is a person's recorded statement about a security control (a recommended setting or practice). `attested` says that the control had no attestation until this one was recorded. `accepted_risk`, shown as Accepted risk, says that the control is not in place and the organization accepts the risk. For such an activity, `created_at` gives the time when the person attested.